**Briefing: what to expect from the Slack plugin's `find-discussions` output**

*What it is.* `find-discussions` is a command in the partner-built Slack plugin, kept in Anthropic's knowledge-work-plugins repository on GitHub at `partner-built/slack/commands/find-discussions.md`. Its job is to find discussions about one specific topic across Slack channels. The user provides that topic, and the command reads it from `$ARGUMENTS`.

*What is needed first.* The plugin works with Cursor IDE or the Claude Code CLI, and it requires access to a Slack workspace whose admin has approved MCP integration. In Claude Code, the user is prompted to authenticate into the workspace through OAuth.

*How results are arranged.* The command instructs Claude to organize what it finds by relevance. The date of a discussion is one of the details shown, but relevance is what governs the organization.

*What each entry contains.* Every discussion in the report is meant to carry the same four items: the channel name, who started the discussion, a brief summary of the conversation, and the date.

*How long the report runs.* Claude is told to include only the top 5-10 most relevant discussions. The reason given is to keep the results manageable.

*What happens with an empty search.* If no results are found, the command has Claude propose next steps for the user, either alternative search terms or broader queries to try.